**Decision guide: where do I get the project ID for a project tag request?**

Claude Enterprise organizations label claude.ai projects with project tags, such as `cost_code` set to `CC-4410`, to group usage and cost. The Admin API endpoints that read and set those tags (in beta for eligible organizations, header `ce-project-tags-2026-10-09`) need a project ID, yet none of them lists projects. You have to bring the ID from somewhere else, and the right place depends on the kind of project.

| Question | New projects experience | Classic project |
|---|---|---|
| What is the project? | One ongoing conversation in which Claude coordinates related work | A bundle of chats |
| How does the ID begin? | `chan_` | `claude_proj_` |
| Can the claude.ai URL supply it? | Yes | No, the URL holds a different ID |
| Where do you look? | The part of the URL after `/project/` and before any question mark | A CSV export in claude.ai, the Analytics API, or the Compliance API |

**If the project is in the new projects experience,** any person able to open it can copy the ID out of the address bar. A `chan_` ID goes in the same position of the request that a `claude_proj_` ID would fill.

**If the project is classic,** ignore its URL and use one of the three listed sources. Getting IDs from the Analytics API requires the `read:analytics` scope on your Enterprise Admin API key.

**If a classic project has been upgraded** to the new projects experience, the ID you stored earlier is not the one for new work. That work runs in the upgraded project, which has an ID of its own, so an integration has to account for it.